**I've got a habit of running `/clear` constantly. If an MCP task is still going in Claude Code, do I lose its result?**

No, as long as you leave Claude Code open. The result of the MCP task (a long job the MCP server runs itself) is delivered to whichever conversation you're currently in. The same holds after `/branch`, and after you `/resume` a different session that isn't running in the background. Exiting changes things. After an exit, go back to the session where the task was started:

```bash
claude --resume
```

Pick the original session, not the conversation you had moved to afterward.